**`roles/claude.viewer` and the eight reads it excludes**

`roles/claude.viewer` bundles every `get` and `list` IAM permission on workspace resources in Claude Models on Google Cloud (Anthropic managed). Eight read permissions fall outside that bundle:

* Encryption key registrations: `externalKeys.get`, `externalKeys.list`
* Safety Cases API: `complianceReviewCases.get`, `complianceReviewCases.list`, `complianceReviewNotices.list`, `complianceReviewItems.get`
* Usage and cost reports: `usageAnalytics.list`, `costAnalytics.list`

`roles/claude.user` lacks these eight as well. The one predefined role that grants them is `roles/claude.admin`.